People who already have an account with TwinMind, the AI meeting memory app, can use that same account when they bring their meeting notes, action items and transcripts into Claude. The Claude marketplace listing for the TwinMind connector puts it in one line: "Works with your existing TwinMind account."